During a design review at a data-analysis startup, an engineer asks why the new storage setup needs a separate key. The company's agents run code over customer spreadsheets on a self-hosted Claude Managed Agents server deployed with Docker Compose. The draft plan grants bucket access to the cloud role attached to the host machine, which would avoid managing another secret.

That plan is unsafe. The bucket is the file store for the Files API (in preview on self-hosted servers), which means it holds the contents of each file. Code running in an agent's session could take the host's cloud role, and with it reach every file in the bucket, not just the spreadsheets for its own job.

For a bucket on Docker Compose, the fix is to pass the server a credential specifically for the bucket and not use the host's cloud role for it.